Equity researchers at an investment firm change the model by hand every morning, because the company-wide starting model is lighter than their work needs. Raising the default for all staff would increase spend for people who don't need the heavier model.

Claude Enterprise solves this with default models by role, set through Custom Roles. The admin keeps one default for the organization and assigns another to particular roles. For example, Claude Opus can be the org default while Claude Fable is the default for research and analysis roles.

The org default is set at Organization settings > Models. For the role default, the admin goes to Organization settings > Roles, selects a role, and opens the Models tab. This builds on role-based access control (RBAC) groups, and custom roles take effect only for members whose organization role is set to Custom.